# Code review: permission rules in a Claude Code settings file

A teammate proposed these Claude Code permission rules, all in one settings file:

```text
allow:
  Edit(./Finance (2024)/**)
  Read(./project/**)

deny:
  Read(secrets/**)
  Read(!secrets/public/**)
  Read(~/notes/**)
  Read(!~/notes/public/**)
```

**`Edit(./Finance (2024)/**)`: approved.** Claude Code reads rule paths as gitignore patterns, and the parentheses match the `Finance (2024)` folder exactly as written. Be careful with later edits to allow rules, since one whose path isn't usable as a gitignore pattern doesn't approve anything.

**`Read(./project/**)`: approved, with a caveat.** Your description says this rule covers everything reachable from `project/`. It doesn't cover symlinks that lead elsewhere. An allow rule applies to a symlinked path only if the requested path and the file it resolves to both match. A deny rule needs just one of the two to match.

**`Read(!secrets/public/**)`: won't work.** A leading `!` in a deny or ask rule is a gitignore negation, meaning an exception to earlier rules. The line above it blocks `secrets` as a whole directory, and no negation can reopen files inside such a directory. Claude Code will keep blocking `secrets/public`. If Claude should read those files, move them out of `secrets`.

**`Read(!~/notes/public/**)`: won't work.** The `~/` after the `!` doesn't anchor this pattern at the home directory. Claude Code evaluates a negation against the current directory whether `/`, `~/`, or `//` follows the `!`, so it can't touch a rule anchored by one of those prefixes. `Read(~/notes/**)` remains fully in force. Replace the pair with deny rules naming only the subfolders you want blocked, for example `Read(~/notes/drafts/**)`.